`AnalyticsOrder` is the sort-direction type in the Claude organization Analytics API. It accepts one of two values:

```
AnalyticsOrder = "asc" or "desc"
```

The direction applies to the field named in `order_by`. When `order_by` is omitted, it applies to the endpoint's default sort field instead. Its default depends on what is being sorted: `asc` for the endpoint's sort column, and `desc` when `order_by` names a metric, which makes the result a top-N ranking.